On the operations dashboard of a food delivery app, an order's journey is visible step by step until it reaches the Java service that asks Claude to rewrite driver instructions. There the timeline has a gap, and the on-call engineer has been filling it with log lines and guesswork.

OpenTelemetry tracing in the Anthropic Java SDK closes that gap. Once the application registers an OpenTelemetry tracer provider, the SDK emits a span, a record of a single operation, for each request it sends to the Claude API. Ten requests sent means ten spans. The registered provider is the condition, so the engineer's work is to set one up in the application.

Getting those spans onto the dashboard is a further step of sending them to the team's observability platform, which Anthropic's guide "Set up OpenTelemetry with the Anthropic SDK" walks through.